**Is listing the server in MCPServers all the MCP Connector needs?**

I filled in `MCPServers` on my Go request to the Claude API and left `Tools` empty, reasoning that the server already knows its own tools. A colleague says that's incomplete. Who's right?

**Answer:** Your colleague is. The MCP Connector (beta) takes two pieces on `client.Beta.Messages.New`: the server definition in `MCPServers`, and a `BetaMCPToolsetParam` in `Tools` whose `MCPServerName` refers to that same server. In the Anthropic Go SDK the pairing looks like this, with `my-server` in both places:

```go
Betas: []anthropic.AnthropicBeta{anthropic.AnthropicBetaMCPClient2025_11_20},
MCPServers: []anthropic.BetaRequestMCPServerURLDefinitionParam{
    {URL: "https://mcp.example.com/mcp", Name: "my-server"},
},
Tools: []anthropic.BetaToolUnionParam{
    {OfMCPToolset: &anthropic.BetaMCPToolsetParam{MCPServerName: "my-server"}},
},
```

If you rename the server, update both entries.